Suppose Claude requests a command that hangs. A finished Claude API bash tool integration handles this in two moves once its deadline passes: it kills the shell and all processes that the shell started, then brings up a restarted session. This timeout is the piece you have to add yourself when building on the Python `BashSession` example, because that minimal class leaves it out.